A language-tutoring app needs quick replies, so its developer times two prompt variants against the Claude API. His stopwatch starts when a test case enters the worker function and stops when the row is written to disk. Variant A seems much slower, though its logs mostly show that it hit more 429 errors that afternoon.

The timer is measuring the test rig along with the model. The model-latency column of an eval should time the final successful request only. Four things stay out of it:

- client-side retries
- backoff sleeps between attempts
- local queueing behind a semaphore (the lock that limits concurrent requests)
- post-processing of the output

With those included, whichever variant ran into more transient errors looks slower. If the end-to-end duration is useful too, record total wall-clock time in a separate column.